**Delete Skill Version on Google Cloud (Anthropic managed)**

Delete Skill Version, from the Claude API's beta reference, is reached on Google Cloud (Anthropic managed) through `claude.googleapis.com`. The URL contains the Google Cloud project, the `global` location and the workspace ID before `/invoke/v1/skills/$SKILL_ID/versions/$VERSION`. The bearer token is an access token printed by gcloud.

```bash
curl https://claude.googleapis.com/v1/projects/$ANTHROPIC_GOOGLE_CLOUD_PROJECT/locations/global/workspaces/$ANTHROPIC_GOOGLE_CLOUD_WORKSPACE_ID/invoke/v1/skills/$SKILL_ID/versions/$VERSION \
    -X DELETE \
    -H 'anthropic-version: 2026-10-21' \
    -H "Authorization: Bearer $(gcloud auth application-default print-access-token)"
```